An older Claude project gains expanded capacity the same way any other project does. If its owner is on Pro, Max, Ultra, Team, or Enterprise and keeps adding files until the knowledge goes beyond the context limits, Claude begins retrieving relevant information from the uploads automatically. This applies to every existing project, and the mechanism behind it is retrieval augmented generation, usually shortened to RAG.